**Compartment ID field under Encryption key**

**Compartment ID** is a value that the Claude Console displays under **Encryption key** on the Data retention page, at https://platform.claude.com/data-controls/retention. A dropdown menu at the top of that page selects the workspace, so choose the right one before copying. The copied value goes into an AWS KMS key policy that limits a customer-managed encryption key (CMEK) to specific workspaces, where it marks that workspace as allowed to use the key.